**I've shipped a few Claude skills with just a name and description. What else can go in the frontmatter, and can I limit which tools a skill uses?**

Three optional YAML frontmatter fields are listed in Anthropic's Complete Guide to Building Skills for Claude. The license field is for open-source skills, with MIT as the example. The allowed-tools field is the one you want for restricting tool access. The metadata field holds custom fields such as author, version, mcp-server, category, tags, documentation and support. The guide's example fills them in this way:

```yaml
name: skill-name
description: [required description]
license: MIT
allowed-tools: "Bash(python:*) Bash(npm:*) WebFetch"
metadata:
  author: Company Name
  version: 1.0.0
  mcp-server: server-name
  category: productivity
  tags: [project-management, automation]
  documentation: https://example.com/docs
  support: support@example.com
```